A technical writer named Ingrid is fact-checking an article on a published speed comparison between model settings. Her editor has asked whether any attempts were thrown away, and whether some setting was slowed by starting with an empty cache.

The comparison is `race.jsonl`, the final run in the Claude Cookbooks latency optimization results, and the answer to both questions is no. The run made 16,632 task attempts and all 16,632 count, over 3 rounds and 36 settings.

Prompt caching was on for every line. Each setting also had its cache written before its tasks started, which is why no counted attempt found the cache cold. That differs from `sweep.jsonl` in the same folder, where 67 attempts were left out because the cache was cold on the first request. Ingrid can note that the `race.jsonl` timings all describe requests with a cache already written.